A backend developer at a logistics company prototyped a graph of suppliers and shipments in a Python notebook, with everything held in memory. The graph keeps growing, and he fears that adopting a database means rewriting his Claude prompts and pipeline.

It doesn't. In the pipeline from the Claude Cookbook guide "Knowledge graph construction with Claude", the in-memory graph library NetworkX is fine up to a few hundred thousand edges. Below that size, he can stay as he is. Beyond it, the schema maps directly onto a property graph such as Neo4j or Neptune, or onto three Postgres tables for entities, relations and aliases. Only the persistence layer changes. The extraction code, which pulls entities and relations from text, and the resolution code, which merges name variants, both stay the same.